**Q: Anything to watch for with LiteLLM and a context-trimming agent on Claude Sonnet 5.6? It wipes old tool results and sometimes takes a tool away partway through.**

A: All three habits have a migration step, no matter which Sonnet or Haiku model you start from. For the wiped results, test any agent that clears tool results against Claude Sonnet 5.6 before relying on it. For tools that you take away mid-conversation, use `tool_removal` blocks. For LiteLLM, show progress and avoid timeouts. That last step also applies if you stream thinking summaries or have a client that waits for text. Thinking can't be disabled on Claude Sonnet 5.6, so these checks matter even for code that used to run without it.